To spot refused requests, a developer at a sailing-club weather briefing service searches the error text for the word "approved". The match is fragile, and it can't say which approval is missing.

Claude Platform gives an exact value to check. In a workspace with Enterprise Frontier Safeguards (EFS) on, a request that Anthropic refuses for lack of approval returns a 400 error, and the specific code is at `error.details.error_code`. With the other fields left out, the relevant part looks like this:

```json
{"error": {"details": {"error_code": "storage_not_approved"}}}
```

Three values are possible:

- `storage_not_approved`
- `human_review_exemption_not_approved`
- `access_transparency_not_approved`

The developer can drop the text search, check for status 400, read that nested field, and treat a match on any of the three codes as an EFS approval refusal.